Allowing or blocking a host for Claude works only when Claude's request passes through the network layer that applies the rule. An environment is the sandbox where Claude works, and a self-hosted one might go around that layer. Keep this in mind when creating domain entries, the allow and block rules in a Claude Tag Bundle, through the Claude Tag API (beta, for Claude Enterprise organizations only). The network layer that the entries need is called Agent Proxy.